**Exercises: predict what a self-hosted Claude Managed Agents server does**

Model Context Protocol (MCP) servers give agents tools, and the self-hosted server connects only to allowed hosts. Assume this applied configuration:

```yaml
mcp:
  allowed_hostnames:
    - tools.example.com
    - wiki.internal.example.com
```

**1. An agent is saved with an MCP server on `other.example.com`.**
The save returns `400` with `MCP server URL host "{host}" is not allowed`. Allow the host and apply the change first, then add the URL with the MCP connector.

**2. The URL is `http://tools.example.com`.**
It breaks the rule that URLs use HTTPS unless the host is a loopback address.

**3. Someone points an agent at a different port on `tools.example.com`.**
The entry has no port, so anyone able to save an agent can choose any port. If the host runs other services, list `tools.example.com:443`.

**4. `wiki.internal.example.com` resolves only to `10.1.2.3`.**
The agent saves, but its MCP tools are missing, since by default allowed hostnames are contacted only at public addresses. For names resolving into `10.0.0.0/8`, `172.16.0.0/12`, or `192.168.0.0/16`, also add the name, without a port, to `mcp.private_hostnames` and apply. Do this only if you control its DNS records, because their controller can steer your server to other private addresses.

**5. Another group controls those DNS records.**
Use the IP address, as you would for a server outside those three ranges. Add it to `mcp.allowed_hostnames`, apply, and put it in the agent's MCP server URL. The certificate must include the address. List it only if you trust your other allowed MCP servers, which can redirect requests to it.